New sales hires can practice against the objections that came up in deals the team actually lost. Once Claude has built a set of competitive battlecards (sales reference cards on each rival) from loss data, the same conversation can continue with a request for practice calls. Each one can contain the objection, the team's response and the follow-up questions likely to come next. Claude delivers these as realistic role-play scenarios for sales training.